**Q: If an on-call role can read webhook details on Claude Platform on AWS, can it see the signing secrets as well? I'd assumed a read grant returns the whole object.**

It can't see them. Webhook signing secrets are write-only on Claude Platform on AWS. The `aws-external-anthropic:GetWebhook` IAM action authorizes `GET /v1/webhooks/{id}`, and that call returns the webhook's metadata only, with no signing secret in the response. Granting `GetWebhook` to your on-call role therefore lets it inspect a webhook without revealing the secret. Changing the secret is a separate permission: `RotateWebhookSecret`, which authorizes `POST /v1/webhooks/{id}/regenerate_signing_secret`.